**Q: Can I run an allowlist for MCP tools in Claude Desktop on 3P, with everything off except what we've approved? It needs to cover Code sessions too.**

Yes, this deny-by-default posture is supported, including in Code sessions. In the `toolPolicy` of a `managedMcpServers` entry, block the wildcard and add an exact `"allow"` entry for each approved tool (names below are examples):

```json
"toolPolicy": {
  "*": "blocked",
  "search_tickets": "allow",
  "get_ticket": "allow"
}
```

The pattern fails on a marketplace plugin's own server. There the wildcard `"blocked"` outranks an exact `"allow"`, so your approved tools would be blocked along with the rest. Also, in local and SSH Code sessions `"allow"` doesn't pre-approve a tool, so users can still see an approval prompt.